**We're picking a version string format for our plugins. Which ones show up properly in the API?**

The Claude Enterprise Plugins API derives `manifest_version` from the declared `version`. It removes one leading `v` or `V`, then returns `null` if the remainder does not start with a digit. It is also `null` for more than 64 characters or for anything besides ASCII letters, digits, `.`, `+`, and `-`.

| Declared | `manifest_version` |
| --- | --- |
| `"v1.4.0"` | `"1.4.0"` |
| `"2.0.0-rc.1"` | `"2.0.0-rc.1"` |
| `"latest"` | `null` |
| `"1.0_beta"` | `null` |

A plugin version whose `version` was not recorded can read `null` too. No format gets an upload refused, and `manifest_version` is not unique, so it cannot serve as a key.